Every time the museum opens an exhibition, its communications lead, Hannah, faces a blank document and tries to remember which headings the last plan had. She usually forgets either the calendar or the measures of success.

The `/campaign-plan` command in Claude's Marketing plugin gives her a starting point that is already structured around objective, audience, message and metrics. It generates a full campaign brief with:

- objectives
- audience
- messaging
- channel strategy
- content calendar
- success metrics

Hannah adds the Marketing plugin, which ships with the command, and runs `/campaign-plan` in Claude Cowork. If the museum's admin manages plugins and Marketing isn't available to her yet, she can skip the plugin and ask Claude in an ordinary prompt for a brief with the sections she names.